**`tool_result` messages and thinking stripping**

A `tool_result` is the block in a user message that returns a tool's output to Claude after a `tool_use`. In the Claude API, a user message carrying one belongs to the turn in progress. On Claude Haiku 4.5, which strips earlier thinking by default, it therefore leaves that turn's thinking blocks (Claude's reasoning) in the context. Stripping is triggered by a user message that isn't a tool result. The same rule covers Claude Sonnet 4.5, Claude Opus 4.1, Claude Opus 4 and Claude Sonnet 4 on platforms that still serve them.